**If Claude isn't thinking, what happens first in the turn? And should I strip the effort setting from those requests as dead weight?**

Keep the effort setting, because it still does something. With thinking off on the Messages API, for example Claude Haiku 5.5 with `thinking.type` set to `"disabled"`, there is no reasoning stage at the start. Claude goes straight to its answer or its first tool call, and the response has no reasoning blocks. Effort continues to apply to the text and the tool calls that Claude produces. It also has a ceiling here: Claude Haiku 5.5 turns thinking off only at `high` effort or lower. One exception to note when parsing: on Claude Sonnet 5.5 with `"between_tools"`, progress updates still come as thinking blocks.